**Settings > Config in the Claude for Government admin portal**

**Settings > Config** is the menu path that opens the Config page in the Claude for Government admin portal. For an organization owner, the starting point is the organization view of the portal. From that view, the owner goes to **Settings** and then **Config**, which brings up the organization-level page where product settings for all members of the organization are set.